**`'contentMode' => 'content'`**

The pair `'contentMode' => 'content'` tells the Anthropic PHP SDK to record content in the OpenTelemetry traces of a client's Claude API calls. Its position matters: the pair goes inside a nested `traces` array, which is itself an entry of the `openTelemetry` option given to the `Anthropic\Client` constructor. It can be combined with `tracerProvider`, as in this example, where `$tracerProvider` is an existing OpenTelemetry tracer provider.

```php
$client = new Client(
    openTelemetry: ['tracerProvider' => $tracerProvider, 'traces' => ['contentMode' => 'content']],
);
```